**Q: I have dozens of possible examples, including some nice ones from other projects. How should I pick which go into my Claude prompt?**

Two selection rules apply. First, include examples that address your most common failure cases, the kinds of input where responses most often go wrong. If sarcastic tweets are the usual trouble spot in your sentiment classifier, include one like "Oh yeah, I really needed a flight delay tonight! Excellent!" labeled "Negative". Second, keep the examples relevant to your specific task. A polished sample from another project only belongs in the prompt if it matches what you are asking Claude to do now.